The SonarQube plugin for Claude scans content for secrets before the model sees it, according to SonarSource. Every file Claude reads and every prompt the user enters is checked automatically against 450+ secrets patterns, and the check happens before the content reaches the LLM (large language model) context window. SonarSource describes the aim as preventing secrets from ever leaking to the model.